**Where does my spawn script get the per-session secret from? I use `ant beta:worker poll --on-work`.**

From stdin. For self-hosted Claude Managed Agents, `ant beta:worker poll --on-work` calls your script once for each work item it claims and feeds it that item as JSON on standard input. It does not set `ANTHROPIC_WORK_SECRET` in the script's environment, so the script has to pull out the `secret` field and export it:

```bash
ANTHROPIC_WORK_SECRET="$(jq -r '.secret // empty')"
export ANTHROPIC_WORK_SECRET
```

This value is the per-session credential that the SDK worker inside the sandbox uses, including for downloading memory stores. After the export, forward the variable into the container that serves this session and no other. Never write it to logs.